An install count of 256,017 was displayed on the Claude marketplace page of a plugin for building features systematically, with agents for codebase exploration, architecture design and quality review. That number was the listing's own figure for Feature Dev, the plugin that is started with the `/feature-dev` command.